An office manager at a small veterinary clinic handles the practice's phone line, its text messages, the occasional fax and the staff chat. She wants to know whether Claude can help with all of these or only with one.

The RingCentral plugin, listed in the Claude marketplace on claude.com, covers both RingCentral phone and RingCentral Team Chat. According to its listing, users can review calls, voicemail, SMS and faxes, and they can find colleagues. They can also manage messages, tasks, notes, events, teams, webhooks and Adaptive Cards. That range takes in everything on her list: calls, texts and faxes under review, and staff messages under management. To get it, she opens the listing at claude.com/marketplace/plugins/ringcentral and selects "Add to Claude".